**What is the `diagnostics` object on a Claude API response actually describing? The old request, the new one, or both?**

It describes the difference between them, specifically the first point at which they diverge. When you use cache diagnostics, the API keeps a fingerprint (hashes and token-count estimates) of each request that includes `diagnostics`, keyed by response `id`. Once your next request names that `id` in `diagnostics.previous_message_id`, the API builds the fingerprint for the new request, compares it with the stored one, and attaches the outcome to the response. Keep the word "first" in mind: the object identifies the earliest divergence, whether in the model, system prompt, tools or message history, and is not a full diff.